Before approving a diagnostic run, the lead of a language-tutoring app asks what it will send to Claude Opus 5.5 and whether it is free. The run is the `--self-test` mode of `drop_block_probe.py`, which confirms that the Claude API's preserved-thinking check (the match between a `thinking` block and the conversation before it) is active. It uses the `thinking-binding-controls-2026-08-01` beta.

The self-test makes three short requests:

1. A mint: a one-turn conversation that produces a thinking block.
2. An honest replay: the same conversation sent back unedited as turn two.
3. An edited replay: the conversation sent again with the first user message changed.

It is not free. All three requests are billed at the model's normal rates, so the cost is stated and approved before the run.